A product manager wants to try a launch review today and tune the details next month. The quick start path of the cold-start-interview skill, in the product-legal plugin of Anthropic's claude-for-legal repository, allows that. Claude is told to ask only Part 0 (role, practice setting, integrations) and the product area. It writes the config with `[DEFAULT]` markers on everything else, including the launch review framework, risk calibration and marketing claims posture.

The closing message says the commands are usable right away, and that output which feels off usually means a default needs tuning. Later, the manager can run the whole interview:

```
/product-legal:cold-start-interview --full
```

To redo a single part instead:

```
/product-legal:cold-start-interview --redo <section>
```